**Q: I'd like a little label in my Zoom video web app saying who is presenting. Is there a way to ask the SDK directly, rather than tracking events myself?**

The Zoom Video SDK for Web, imported from `@zoom/videosdk`, has two methods on the media stream for this. `stream.getShareUserList()` returns who is currently sharing. `stream.getActiveShareUserId()` returns the user ID of the active sharer. The `ScreenShareManager` example class in the Zoom plugin's screen-share guide wraps both, after setting `this.stream` from `this.client.getMediaStream()`:

```javascript
// Get who is currently sharing
getShareUserList() {
  return this.stream.getShareUserList();
}

// Get active sharer's user ID
getActiveShareUserId() {
  return this.stream.getActiveShareUserId();
}
```

Use the first for a list of all current sharers and the second when only the active sharer's ID matters.